The prior-model procedure in Claude for Manufacturing's `adapt-prior-model.md` runs two integrity checks on the copied CAD document. Before any change, its bodies and sketches must match the prior model's list name for name, since a copy is not empty. After the parameters are applied, it must hold those same names plus only what the step created. Anything extra is foreign geometry. At the first check that means the add-in is replaying an earlier script, so Claude stops and asks the user to restart Fusion. At the second, the step fails and both lists are recorded.